**I've got an `activate_skill` tool working for Agent Skills, but it dumps raw markdown. Could someone show me a better shape for the result?**

Consider wrapping the result in identifying tags. One layout puts the `SKILL.md` body inside a tag named for the skill, then adds the skill's directory, a note on relative paths, and a list of bundled files:

```xml
<skill_content name="pdf-processing">
# PDF Processing

[rest of SKILL.md body]

Skill directory: /home/user/.agents/skills/pdf-processing
Relative paths in this skill are relative to the skill directory.

<skill_resources>
  <file>scripts/extract.py</file>
  <file>scripts/merge.py</file>
  <file>references/pdf-spec-summary.md</file>
</skill_resources>
</skill_content>
```

This wrapping is a suggestion for agents with a dedicated activation tool, and the format above is an example. Each `<file>` entry names a resource without including its contents.